A tool's `run` closure in the PHP SDK tool runner (beta) for the Claude API holds the code that executes when Claude calls the tool. Any exception it throws is caught by the runner and forwarded to Claude automatically as a tool result with `is_error: true`. The PHP runner does not currently reveal tool results before it appends them, so a developer who needs to look at or replace the error content uses the manual `pushMessages()` pattern.